A security check that precedes each deployment is one of two safeguards in a Claude plugin for putting applications on AWS. The other comes earlier: security defaults are applied during code generation, the stage at which the infrastructure code is written. Both measures are part of Deploy on AWS, whose listing says "a security check runs before every deployment."